"Fast", "user-friendly" and "intuitive" are words that leave an acceptance criterion ambiguous, since none of them says exactly what outcome is expected from the feature. A spec writer is advised to avoid them and to spell out their meaning in concrete terms. All three appear as examples of wording to avoid in write-spec, the skill for feature specs and product requirements documents in Anthropic's product-management plugin.